**Q: Fresh directory, Go installed. Commands to get a Claude API program running?**

Initialize a module, then fetch the Anthropic Go SDK. These are the commands from the Claude API quickstart:

```bash
mkdir claude-quickstart && cd claude-quickstart
go mod init claude-quickstart
go get github.com/anthropics/anthropic-sdk-go/v2
```

The path ends in `/v2`, and the suffix belongs in your import statement as well. In code you refer to the package as `anthropic`, for example `anthropic.NewClient()`.

```go
import "github.com/anthropics/anthropic-sdk-go/v2"
```

Put your program in a file named `main.go` and start it from the module directory:

```bash
go run .
```

The SDK finds credentials by itself: it reads `ANTHROPIC_API_KEY` when that variable is set, and otherwise uses the sign-in from `ant auth login`.